**What `null` means in Security posture results**

In the Security posture results that Anthropic's Compliance API returns for an organization, fields are never omitted. A field that has nothing to report still appears, with the value `null`. A parser therefore tests values and does not need to test whether a key exists. The same rule of careful parsing extends to times, which carry either six fractional digits or none and must be compared as times, not as text.

Four fields of a control entry can be `null`, and each one means something different.

`current_value` is `null` in two situations: the control is a manual one, or no value was read. It does not mean "Off", which appears as display text of its own.

`desired_state` holds the recommended value and is `null` when this organization has none. The control `allowed_invite_domains`, for example, can show a `current_value` of `example.com` beside a `null` recommendation.

`setting_name` is `null` when the control reads no entry in the organization's effective settings. Otherwise it gives that entry's `name`, which code looks up in the same organization's effective settings in order to compare values. A non-null name carries two cautions: the lookup may come back with nothing, and two controls may point to the same name.

`attestation` is the easiest to misread. It is `null` while `status` is `descriptive`, `not_applicable`, or `not_evaluated`, and in certain other cases where the response does not show an attestation, so `null` is no proof that nobody attested. The reverse inference fails too: an attestation object can be present while the attestation is not in effect.